**Getting Claude to think before it calls a tool**

A developer wants Claude to reason and then call a tool, but the Claude API response opens directly with the call and has no thinking block. This happens when the request forces the call, either by requiring any tool or by naming one. The way around it is to stop forcing and move the instruction into the prompt, for example by saying under which conditions to use the tool. In the request, that means changing `tool_choice` from `any` or a named tool to `auto`.